Classifying incoming messages, extracting fields from text and routing requests are jobs that often run at high volume and need quick responses. Among the latest Claude models, the one meant for such high-volume, latency-sensitive work is Claude Haiku 5.5. If an application instead calls for the best mix of speed and intelligence, the model that fits that description is Claude Sonnet 5.6.